A developer working on a subtitle-translation tool typed an overall accuracy figure into the state file for one prompt version. The eval report shows a different number, and editing his figure changes nothing.

This follows from how the hillclimb report treats the hillclimb state schema (v2). The field `variants[].metrics`, which stores values for a whole variant, is only a fallback. It serves metrics that never appear in any example's `scores`. Once a metric appears per row, the per-variant `metrics` value for it is ignored, and the report computes the aggregate from `examples[].results`.

His subtitle cases each carry an accuracy score, so the rows decide the number. To change it, he has to correct the per-row `scores`. The per-variant field remains the right home for a figure with no row-level data, such as a `train_score` pulled from `summary.json`.